Stopping an agent partway, steering it in a new direction, sending it events, and reading its responses as they stream are all possible while a Claude Managed Agents (beta) session is still running. These abilities belong to the session event stream. As an example, a developer watching an outcome, which is a rubric-graded goal, can send `user.interrupt`. The `span.outcome_evaluation_end` event then reports its `result` as `interrupted`, and a new outcome can be started.